# How to check an MCP tunnel before contacting Anthropic

Use these steps when the proxy of a Claude Enterprise MCP tunnel reports problems and you are preparing to escalate.

1. **Verify the certificate authority (CA).** If `tls handshake failed` recurs on each request, print the CA fingerprint and see whether it matches an entry under **Certificates** on the tunnel's page in claude.ai. A CA of your own that was never added needs an Owner to add it. A revoked or expired CA calls for replacing the tunnel's CA.

2. **Test your own server certificate.** The same repeated error arises when a certificate that you supply falls short of a requirement. Check it, and renew with one that passes.

3. **Consider how the server learns its public URL.** No forwarding headers are added by the proxy, and `Cookie`, `Forwarded`, `X-Forwarded-*`, `X-Real-IP`, and similar ones are removed from requests. An MCP server that relies on `Host` or forwarding headers to build that URL needs the tunnel hostname set in its configuration.

4. **Collect `doctor` output.** The tunnel client includes a `doctor` command. On Helm, with the install name `mcp-tunnel`:

```bash
kubectl -n mcp-tunnel exec <pod> -c tunnel-client -- \
  /tunnel-client doctor --config /etc/tunnel-client/config/tunnel-client-config.yaml
```

5. **Review the log lines.** Do this before sending anything, because tunnel logs can hold sensitive data.

6. **Send the report to your Anthropic account team.** Include the tunnel ID, the tunnel domain, the time of the failure, the `doctor` output, and the reviewed log lines.